**Live reload and name clashes across an added directory**

Suppose a shared folder and a project both contain a command with one name. Claude Code resolves the clash in favor of the project, and the shared folder's version is not the one that runs. Reload behavior also varies by type within the shared folder. Its `.claude/skills/` content gets live reload, whereas `.claude/commands/` and `.claude/agents/` are loaded without it. These rules describe how Claude Code treats a folder passed with `--add-dir`.